**Q: My understanding is that Capitec did the safety work first and only then built things with AI. Have I got the order right?**

Yes. Anthropic's Claude case study reports that Capitec made its backbone safe for AI before it built anything with AI. Group CIO Andrew Baker put it this way: "The biggest thing we didn't do is focus on asset creation. We focused on asset protection." The groundwork came from the South African bank's rebuild on Amazon Web Services (AWS), which had already separated the systems that write data from the systems that read it. Capitec's own engineers built the bank's AI guardrails on top of that split.